Suppose Claude calls a Python weather tool with a blank location and receives the error "Location cannot be empty." That text identifies exactly what to fix, so Claude might make a second attempt with a real location filled in. This chance of self-correction exists because Claude can read the errors that come back from tool functions, the Python functions it calls in Claude API applications. It is the reason that providing meaningful error messages is a best practice for writing them.